A company that serves a customer through Claude Platform may wonder whether its system prompt becomes part of the conversation records for a customer with their own bucket. On Claude Platform, that prompt is left out, along with the company's output schemas, its MCP server definitions, and its tool definitions. The records in question are the customer's Enterprise Frontier Safeguards Transcripts, and the exclusion is one of the points to tell the customer.